**Off and on again doesn't reset the log**

After a noisy week of testing, a developer at a language-learning startup finds thousands of throwaway events cluttering the company's Claude activity history. He plans to flip recording off and on again, expecting a clean slate.

That history is the Activity Feed, the Compliance API's record of organization-wide activity events, and the toggle doesn't clear it. Turning off the Compliance API leaves earlier Activity Feed events undeleted. Its effect on ordinary events is to stop new activity from being recorded until the Compliance API is on again, at which point recording resumes.

The attempt would leave the clutter in place and could cost real data, since activity that goes uncaptured during the off period can't be recovered. He does better to leave the **Compliance API** toggle on and drop the test week's events in his own client after reading `GET /v1/compliance/activities`.